**Reading the `memver_` prefix**

`memver_...` is the ID format of a memory version in Claude Managed Agents (beta). A memory store is workspace-scoped persistent memory that survives across sessions, and it holds text documents called memories, whose own IDs look like `mem_...`. Each mutation in the store yields an immutable snapshot, which is the memory version. Developers rely on these snapshots to audit memory changes and to roll them back. Memory store endpoints use the `agent-memory-2026-07-22` beta header.